An intern joins a fintech startup and hasn't been placed in any team group yet. His onboarding coordinator asks the IT lead what Claude Code rules apply to someone in that position.

The answer depends on the organization's managed settings mode. In `rbac_groups` mode, members who belong to no RBAC Group in `rbac_group_order` receive the default Claude Code managed settings. An RBAC Group is a group that members belong to, and `rbac_group_order` is the organization's ordering of such groups. If the startup is in that mode, the intern gets the defaults.

To read them, the IT lead calls the Claude API's beta endpoint Get RBAC Group Default Claude Code Managed Settings:

```
GET /v1/organizations/claude_code/managed_settings/rbac_group_default
```

It retrieves the default Claude Code managed settings. To confirm the mode and see which groups are in the order, she can call `GET /v1/organizations/claude_code/managed_settings/configuration`.